# Decision guide: choosing a skill in the Streaming Skills Plugin

Each question below points to one skill in the Streaming Skills Plugin, following the descriptions on its Claude marketplace listing.

**Is the task to write or fix Flink SQL for Confluent Cloud?**
Choose `confluent-cloud-flink-sql`. It handles both writing and debugging, for Flink SQL that runs on Confluent Cloud, and it enforces the boundary between the Confluent Cloud dialect and the open-source Apache Flink dialect. A working directory that is a Confluent Cloud Flink workspace is one of the listed cases for using it.

**Do connectors or Tableflow need to reach resources at a cloud provider?**
That is the job of `confluent-cloud-provider-integration`. It guides the user through two activities, setting up a Confluent Cloud provider integration and validating it. With the integration, fully-managed connectors and Tableflow reach cloud provider (CSP) resources via a short-lived assumed identity.

**Is the goal a new skill?**
Use `confluent-skill-creator` when someone wants to author, build or create one. It produces Confluent-specific skills for external users, on technologies that include WarpStream, Apache Kafka, Confluent Platform and Confluent Cloud.

**Does an existing skill need checking?**
For a Confluent agent skill in the repository, `confluent-skill-reviewer` performs the review. It measures the skill against the evals-as-contract rule, the PR template gates, the Confluent conventions in CLAUDE.md and the Agent Skills spec (agentskills.io).

The first two questions concern work done on Confluent Cloud, while the last two concern the making and reviewing of skills.